**Two extracted colors, four text blocks: reading a cited Claude API example**

Two fields requested from "The grass is green. The sky is blue." come back as four text blocks in an example Claude API response for `claude-opus-5-6`. Blocks one and three, "grass_color: " and "\nsky_color: ", are labels without citations. Block two, "green", cites "The grass is green. " with `start_char_index` 0 and `end_char_index` 20. Block four, "blue", cites characters 20 to 36. Both citations report `document_index` 0 and `document_title` "My Document", and both have the type `char_location`.